A developer on a corporate development team is asked to prototype a chat tool that researches acquisition targets. The analysts want it to draw on lessons from earlier deals, and they want to watch what it does as it works.

"Deal Desk" is a Code with Claude workshop with that design. Its folder in the anthropics/cwc-workshops repository is `production-ready-agent/`. It is a chat-first UI over a multi-agent M&A (mergers and acquisitions) research team on Claude Managed Agents.

A coordinator delegates to four parallel research sub-agents. It reads prior-deal lessons from a memory store, reaches Linear via MCP (Model Context Protocol), and emits a graded investment thesis. Meanwhile the UI streams every event and gated tool call, which gives the analysts the visibility they asked for.